The **Audience** mapper on each Keycloak client scope carries the MCP server's URL in **Included Custom Audience**, and one test of the realm edits that URL. The realm here accepts workload authorization grants from a self-hosted Claude Managed Agents deployment. The administrator changes the MCP server's URL in every scope's mapper and has the test agent call a tool, and the session's deployment log must have `did not accept`. This edit covers the test with another audience. Undo it afterward, and confirm that the same call works.